**Q: Quick check: in a Zoom Video SDK JWT, `role_type: 1` means host, right?**

Correct. The `role_type` field in the token payload is 1 for a host and 0 for a participant. The partner-built Zoom plugin for Claude records both values in a comment in its example token endpoint for the Zoom Video SDK UI Toolkit, where the role arrives in the request body and is copied into the payload:

```typescript
role_type: role, // 0 = participant, 1 = host
```

The plugin's React example sends `role: 1` when it asks the backend for a token, so the token it receives is a host token. Sending `role: 0` in the same request would produce a participant token.